**If we think our MCP tunnel was compromised, do we have to tell anyone at Anthropic, or just fix it internally?**

Tell Anthropic. Under the shared responsibility model for MCP tunnels in Claude Enterprise, your organization is responsible for notifying your Anthropic account team if you suspect a compromise. Suspicion is the trigger, so you don't need confirmation first.

Follow the compromise response when both the connect token and the setup token could be exposed, when a TLS private key could be exposed, or when an Owner's account could be. The same response applies to a certificate authority (CA) on the tunnel's page that stays unexplained after you rule out an old CA that an install still serves, even if an Owner has revoked it.